**Arguing for a migration from the code itself**

A language's reputation is not accepted as a reason to leave it in Anthropic's Claude Code Migration Kit. The argument for migrating, which comes first in the analysis, has to be assembled from instances of pain in the repository being surveyed. Each statement needs a file path or a count Claude really collected, and anything lacking one is marked as an assumption. Sampling is permitted for an oversized codebase, provided the skipped parts are disclosed. These rules come from `prompts/00-feasibility.md`, the kit's feasibility prompt.